The clinical-trial-protocol skill in Anthropic's anthropics/healthcare repository sets out three kinds of stopping rules in its Section 10.6 guidance. Safety rules are triggered by excess serious adverse events (SAEs), specific Grade 4 toxicities, or deaths exceeding a threshold, and the figures are left for each protocol to fill in through placeholders such as "[threshold-fold increase]" and ">[X]%". The futility rule applies when conditional power is below 20%. The efficacy rule applies when results cross a pre-specified boundary.